**What "write-only" means for vault credentials**

Write-only describes the secret fields that you supply to a credential in a Claude Managed Agents vault, the store of credentials that Anthropic manages for you. You can send these values to the API, and the API never returns them in a response. Five fields carry this property: `token`, `access_token`, `refresh_token`, `client_secret` and `secret_value`.